A breaking or fundamental change to the MCP Apps specification faces the highest bar: consensus in the working group, followed by approval from the Model Context Protocol (MCP) Core Maintainers and a wider review. An additive change skips the wider review but still needs consensus and then Core Maintainer sign-off. Core Maintainers must also approve any scope expansion, whereas in-scope technical design takes consensus alone. These are the authority rules of the MCP Apps Working Group.